Seeing the cost and real usage of each item in a library, and removing dead weight, is the job of `/skill-doctor`; writing well-formed new entries and trimming, deduplicating or restructuring old ones is the job of `/skill-creator`. Anthropic pairs these with ownership to stop sprawl: each team's DRIs are responsible for quality, distinctness and shipping appropriate evals. What they maintain is the record of how a team works, meaning the steps, rules and judgment calls once kept in a specialist subagent's prompt. In "Building agents: When to fold subagents into your main agent loop," Anthropic places that knowledge in skills.